**Q: New admin here. I suspect Google Workspace gives Claude one email when provisioning and another at sign-in. How do I prove it?**

For an Enterprise plan or Console organization using SCIM provisioning, make three checks in the Google Admin console:

1. **SCIM email:** Go to Apps → Web and mobile apps → [Claude app] → Auto-provisioning and see which attribute is mapped to the email field sent to Claude.
2. **SAML email:** In the same app, open the SAML attribute mapping section, find the attribute mapped to email, and note its source.
3. **One person:** In Directory → Users → [User], compare the Primary email with any listed Alias emails.

Claude needs an exact string match, so an alias on one side and a primary email on the other cannot be matched.